**Should `managed-agents-2026-04-01` go on my Skills API requests too? I've been adding it everywhere to be safe.**

It isn't needed there. The Skills API, which you use to manage custom skill definitions (the skills your own organization builds), is out of beta and needs no beta header at all. The value `managed-agents-2026-04-01` belongs to Claude Managed Agents: agent creation uses it.

Treat the two as separate APIs. Creating or managing a custom skill definition is a Skills API call with no beta header. Creating an agent is a Managed Agents call that uses `managed-agents-2026-04-01`, and that holds even when the agent's `skills` array references a custom skill you made through the Skills API.